**One streamed Claude turn, moment by moment**

Message streaming delivers a Claude Messages API response incrementally, as server-sent events, while it is being generated. Following a single agent turn in order shows where several Claude Platform features appear.

*Before the answer.* With thinking, Claude works through the problem in thinking blocks first. The amount depends on the mode. Adaptive thinking leaves Claude to decide, request by request, whether to think and how much. Extended thinking is manual: each request carries a fixed thinking token budget, `budget_tokens`. Skipping up-front thinking is possible only on models that allow thinking to be turned off. During this phase, thinking titles can stream to the client as short status lines naming what Claude is working on.

*While a tool call is written.* Fine-grained tool streaming passes the tool's input to the client as Claude produces it, and the server neither buffers the JSON first nor checks it. One exception concerns strict tools, whose inputs must follow the tool's JSON Schema: on models later than Claude 5.5, their input can come in larger parts or all at once.

*Between tool calls.* Interleaved thinking has Claude consider each result before its next action. Progress updates also belong to this gap. They are brief notes returned as text, with the reasoning kept hidden.

*At the end.* The client should read the stop reason. This value means that streaming classifiers halted the response for a possible policy violation:

```json
"stop_reason": "refusal"
```